**Q: My Agent Skill handles both new Word documents and edits to existing ones, and the steps are completely different. How do I get Claude onto the right track?**

Use the conditional workflow pattern, which guides Claude through a decision point. The first step identifies the task type and sends Claude to a named workflow:

```markdown
1. Determine the modification type:

   **Creating new content?** → Follow "Creation workflow" below
   **Editing existing content?** → Follow "Editing workflow" below

2. Creation workflow:
   - Use docx-js library
   - Build document from scratch
   - Export to .docx format

3. Editing workflow:
   - Unpack existing document
   - Modify XML directly
   - Validate after each change
   - Repack when complete
```

A request for a new document goes to the docx-js branch, while a change to an existing file goes through unpacking, XML edits, validation and repacking.